A developer who maintains a museum audio-guide scriptwriter is writing a to-do list for a model upgrade. Out of habit from hand-written Messages API loops, the list includes revisiting the output length limit, the thinking configuration and the code that carries conversation history.

Those three items can be crossed off, because the agent runs on Claude Managed Agents (beta). The service manages `max_tokens` (Java, PHP: `maxTokens`; C#, Go: `MaxTokens`), `thinking` (C#, Go: `Thinking`) and the conversation history, so none of them changes for a new model.

What stays on the list is checking workspace access, reviewing prompts, handling refusals, checking progress updates, testing on a copy of the agent, and resending any `effort`, `speed` or `inference_geo` setting in the `model` update. The new model's migration guide gives background on how it behaves differently.